`AWS_DEFAULT_REGION` is a fallback in region resolution for the beta Claude Platform on AWS client. An explicit `aws_region` comes first (`awsRegion` in TypeScript and PHP, `AWSRegion` in Go, `.region()` in Java and Rust, `AwsClientOptions.AwsRegion` in C#). Without one, the client reads `AWS_REGION`, and then every SDK other than Java tries `AWS_DEFAULT_REGION`. After that, TypeScript and Rust consult your AWS config file. Java reads the environment only through `AwsBackend.fromEnv()`.